**Q: I ticked the wrong boxes when creating our Compliance Access Key. Can an admin patch the permissions so we don't have to redeploy a secret?**

That isn't possible. The scopes of a Compliance Access Key (the key with the prefix `sk-ant-api01-...`, used with Claude's Compliance API) are fixed at creation and can't change afterward. To get a missing scope, create a new key with that scope selected and switch your integration over to it.

The 403 `permission_error` message helps you choose: `Got:` lists what the current key carries, and `Needed one of:` or `Needed:` lists what the endpoint accepts. Check every endpoint you call before creating the replacement, and store the new secret right away, because the full value is shown only once.